**Q: How could an older `ant` build send a Claude API request with no credential when I have a perfectly good active profile?**

Check `ANTHROPIC_PROFILE`. In versions of the `ant` CLI before 2.17.0, a name there that matches no existing profile is skipped silently, with no note. `ant` also doesn't try the active profile in its place. If no API key, auth token, Workload Identity Federation variables or platform settings are present, nothing is left to authenticate with, and the request goes out without any credential.

Compare the variable with the output of `ant profile list`, then correct the name or unset it. From 2.17.0, `ant` reports an error for a missing profile instead, unless `ANTHROPIC_API_KEY` or `ANTHROPIC_AUTH_TOKEN` is set.